Applied AI sessions are live group sessions for members of Claude Startups, Anthropic's program for early-stage founders. They are held every other week in a webinar format. Each session covers a topic and includes an AMA (an ask-me-anything question period) with Anthropic's Applied AI team. Members get a link to register by email and in the Claude Startups portal.